# On-call runbook: refusal rate alert with fallbacks enabled

**Applies to:** services that send `fallbacks` to the Claude API under the server-side fallback beta, which retries a request refused by a safety classifier on another model. Refusals are still possible, so classify each sample before escalating.

**Step 1. Read the mode.** Note whether `fallbacks` is `"default"` or a list.

**Step 2. For `"default"`, test these explanations.**
- The single selected model declined as well. Routing goes one level only.
- The refusal's category has no recommended model, or is excluded from server-side fallback.
- Our account can't access the routed model. Such models are removed without an error, which can leave the category empty.
- The requested model has no fallback models, so it ran alone.

**Step 3. For a list, look for an early stop.** An excluded-category refusal from any model in the chain is returned at once. A structured outputs schema that the API accepted but can't enforce on a fallback model blocks that entry and all later ones.

**Step 4. Check the conversation feature.** A Resumable Messages request that resumes after `max_tokens` or the server timeout never falls back; where a fallback does run, the new model restarts the interrupted text. In message threads the API might skip a fallback model, turns from fallback models aren't stored, and all requests of a thread must agree on sending `fallbacks`.

**Step 5. Use credit tokens correctly.** The only betas valid with `fallbacks`, `server-side-fallback-2026-07-01` and `server-side-fallback-2026-06-01` (other `server-side-fallback` betas return 400), are also fallback credit betas. A refusal can include a token; send it only in a request without `fallbacks`.